Amara set up an encryption key record for her organization's Claude account and entered the wrong access role for the company's cloud key store. No workspace has been attached yet, and she wants to correct the connection details.

Those details live in `provider_config`, a body parameter of the Claude API's beta Update External Key endpoint, `POST /v1/organizations/external_keys/{external_key_id}`. The endpoint partially updates an external key config, the organization's CMEK record. `provider_config` holds the identity and auth coordinates of the KMS (key management service) provider. It is optional, may be null, and otherwise takes one of three shapes: `BetaAWSExternalKeyConfig`, `BetaGCPExternalKeyConfig` or `BetaAzureExternalKeyConfigParam`.

Amara should make the correction before attaching workspaces, since `provider_config` cannot be changed once any workspace references the config. If her key is on Google Cloud, its provider and `key_name` cannot be changed at all.